**Q: Which tools in Claude's SNOMED CT Terminology connector start with `snomed_`?**

Seven tools in the SNOMED CT Terminology connector, SNOMED International's connector for the SNOMED CT clinical terminology, carry the `snomed_` prefix:

```
snomed_expand
snomed_get_ancestors
snomed_get_children
snomed_get_descendants
snomed_lookup
snomed_subsumes
snomed_validate_code
```

The names echo the uses given in the connector's marketplace listing: expanding value sets, navigating ancestors, children and descendants in the hierarchy, looking up concepts, testing subsumption between concepts and validating codes. All seven are read-only, as is every other tool in the connector.